Getting a C++ bot from launch into a Zoom Video SDK session on Linux, and back out again, takes seven stages in the partner-built Zoom plugin's example. First an SDK object is created and initialized, then a listener is attached. A session context is filled in and passed to the join call.

```cpp
video_sdk_obj = CreateZoomVideoSDKObj();
ZoomVideoSDKErrors err = video_sdk_obj->initialize(init_params);
video_sdk_obj->addListener(delegate);
ZoomVideoSDKSessionContext session_context;
IZoomVideoSDKSession* session = video_sdk_obj->joinSession(session_context);
```

The sixth stage runs the GLib main loop and the seventh cleans up. The file holding this sequence is `main.cpp` of the Session Join Pattern example in anthropics/knowledge-work-plugins.